Entries in `allowed_hosts` come in two forms for a Claude Managed Agents environment with `limited` (deny-by-default) networking. A bare hostname is an exact match: `example.com` admits that host alone and does not admit `www.example.com`. A wildcard entry, `*.example.com`, admits every subdomain of `example.com` but leaves out `example.com` itself.

```json
{
  "networking": {
    "type": "limited",
    "allowed_hosts": ["*.example.com"]
  }
}
```

Under this block, `www.example.com` and `api.example.com` match, while `example.com` does not.